**What happens to a stuck subagent and its half-finished work**

Running dependency audits in background subagents, Olumide worries about two things. He fears a long but healthy audit will be killed by a timer, and that a frozen one will vanish with its findings. He has started writing his own kill timer around the TypeScript Agent SDK.

Claude Code's subagent stall watchdog, set with the `CLAUDE_ASYNC_AGENT_STALL_TIMEOUT_MS` environment variable in the `env` option of `query()`, already covers both cases. Its timer resets on each stream event, so it measures silence and not total running time. An audit that keeps producing events continues.

When the timer does run out, Claude Code aborts the subagent and reports the stall to the parent. For a background subagent it does two more things: it marks the task failed, and it attaches any partial result, so whatever the audit had produced is passed along.